Whose account does the work, and who pays, depends on the kind of Slack direct message. When you talk to Claude alone and have connected a Claude account, your own account is the one in use. When several people share the direct message, Claude uses service accounts of its own, and the charge goes to your organization instead of your seat. That second arrangement is how Claude Tag handles identity and billing in a group DM.